The shopping agent of Claude for commerce (an open-source blueprint for commerce agents on Claude) searches the catalog, compares finalists, and converts a need the customer describes into a shortlist and a recommendation. It can assemble a coordinated set of items for a trip, an event, or a room and fit that plan to a budget. It fills the cart and hands off to your checkout. Questions about orders, deliveries, returns, and policies are answered from your own order and policy systems. Anything a customer asks it to remember gets applied in later sessions.